Something is off in a meal-planning chatbot that reaches Claude through Amazon Bedrock. The developer wants to try an early-access capability and added its name as an HTTP header on requests to the `bedrock-runtime` endpoint, but the capability never turns on.

The name is in the wrong place. These opt-in features are called betas, and Bedrock's InvokeModel API doesn't read them from a header. It reads them from the `anthropic_beta` array in the request body. A hand-built body therefore needs an entry like this one, alongside the beta's own parameter:

```json
"anthropic_beta": ["compact-2026-09-04"]
```

The rule also covers the Anthropic SDK and the `ant` CLI, since both call InvokeModel on `bedrock-runtime`. In the Python SDK, the developer passes `betas=[...]` to `client.beta.messages.create`, and the SDK places the names in the body.